A tester on a ski-resort guest-email assistant disconnects two resorts, then replays a Claude API call with each resort's last credential. One call is refused. The other, from a long-standing customer, still goes through, and the tester files a bug.

Both results fit how Claude Platform OAuth (beta) works. When a connection, the customer-approved billing link, ends, its tokens stop working, and the Claude API refuses requests that bill that customer with `user_profile_billing_not_authorized`. The exception concerns connections approved with the deprecated `org:billing_attribution` scope: an access token from one of those might keep working until it expires, and access tokens last up to 1 hour. The team should check which scope the older resort approved, and should avoid treating a successful call with such a token as proof that the link is still live.